A technician at a manufacturing plant wrote a script to save a maintenance report that Claude generated, and it crashes on the line that writes the bytes with `'BinaryAPIResponse' object has no attribute 'content'`. The Skills cookbook's CLAUDE.md in anthropics/claude-cookbooks explains the cause. The Files API call `client.files.download(file_id)` returns a `BinaryAPIResponse`, and that object has no `.content` attribute. Its bytes are obtained with `.read()`.

```python
# ❌ Wrong
file_content = client.files.download(file_id)
with open(path, 'wb') as f:
    f.write(file_content.content)

# ✅ Correct
file_content = client.files.download(file_id)
with open(path, 'wb') as f:
    f.write(file_content.read())
```

His download call was already right. Replacing `file_content.content` with `file_content.read()` in the write line is the only change the script needs.